**Sort order and coverage of List Bundles**

List Bundles, the beta Claude API method at `GET /v1/organizations/claude_tag/bundles`, sorts an organization's Claude Tag Bundles by their `created_at` timestamp, with the newest first. The most recently created of the listed Bundles therefore leads the first page of results. One exception applies to what it covers: a Bundle that Claude Tag manages for itself is not listed, so the method's results omit those Bundles.